The corporate-legal plugin's `cold-start-interview` skill, from Anthropic's claude-for-legal repository, caps each interview turn at 2-3 answerable prompts. Subparts count toward the limit, so a single question with 5 subparts is treated as 5 questions. The skill's test is whether the user can answer without scrolling; questions that don't fit on one screen are too many. It also tells Claude to prefer structured tap-through questions where possible, since they need no scrolling or typing.